The weekly channel count at a staffing agency dropped from 140 to 37 with no error in the logs. The developer's loop treated any batch smaller than the requested size as the last one.

That shortcut fails with the Claude Tag API, the beta through which Claude Enterprise organizations manage Claude Tag in Slack. A page of channels can hold fewer channels than `limit`, or none at all, and still carry a cursor pointing to more. The size of a page reveals nothing about whether the list has ended.

The one end signal is a response without a cursor, which in JSON is `"next_page": null`. Until then, the loop sends the `next_page` value unchanged as `page`, with the other query parameters the same, even after an empty page. The SDK's auto-paginating iterator is an alternative that requests further pages itself.